**Injecting one note after a batch of tool calls in Claude Code**

After Claude reads several related files, you might want it told a single time that they belong to one module and that tests must be run. A hook on the `PostToolBatch` event can deliver that note ahead of the next model call by returning:

```json
{"hookSpecificOutput": {"hookEventName": "PostToolBatch", "additionalContext": "These files are part of the ledger module. Run pytest before marking the task complete."}}
```

The field carrying the note is `additionalContext`.